# Worked example: one OAuth app edit, two connectors back out of review

A team runs two published connectors, one for its calendar product and one for its task tracker. Both servers use the same OAuth app, the one behind the team's live server. The team wants Claude to show the **Continue with Claude** dialog box to people who add either connector. That feature is sign-up from your connector, which belongs to the Sign in with Claude beta, so its behavior can change and it might not be suitable for production use.

**Monday.** A developer checks both connectors on their claude.ai test pages. Testing doesn't start a review, so the developer then requests a connector review in the Claude Console. The request is now open.

**Wednesday.** A colleague who doesn't know about the request changes the OAuth app, and this particular change starts a review of the app.

**Result.** The app review cancels the open connector request. The calendar and task tracker connectors each go back to **Test link only** or **Not approved**. Nobody touched the connectors themselves; the edit to the app was enough.

**Recovery.** The canceled request doesn't carry on by itself. The developer waits for the app's review to end and then requests the connector review a second time.

**What went wrong.** The colleague edited the app while a connector review request was open. The cancellation depends on one condition: the change has to start an app review. When it does, the team has to resubmit the connector request, and the time to do so is after Anthropic's review of the app is over. Checking for an open connector request before saving the change on Wednesday would have exposed the conflict.